**Computer use and the Cowork option**

*I started a task with Cowork selected and expected computer use to be available. It isn't. Is there a toggle I overlooked?*

This is a limit of how the task was started. On Team and Enterprise plans where members still see **Chat** and **Cowork** as separate options, computer use doesn't work in tasks started with the **Cowork** option. Its requirements are covered in Anthropic's support article "Set up computer use for Team and Enterprise plans."

If your task only needs websites, browser use is a different capability. Claude can open sites in Cowork through the desktop app's built-in browser or Claude in Chrome, provided an owner has enabled the one you want.